**Q: I went looking for my agent's tool calls in the openshell-policy records and found none. Am I right that they live with Managed Agents instead?**

You are. The openshell-policy reference in anthropics/claude-quickstarts, which proves and records network policy for NVIDIA OpenShell sandboxes, does not record tool calls. They are on the record in the Claude Managed Agents session's event stream, as `agent.tool_use` events carrying `evaluated_permission`. The reference's own ledger, `state/ledger.jsonl`, holds decisions, grants, promotions, shrinks and dispatches. For an audit, the ledger joins to session transcripts and to the OCSF network records by session id; joining per tool call is not yet possible.